"Here are the wash counts, keep the summary short." A car wash franchise's Go reporting tool tacks a friendly sentence like that onto every batch of tool output it returns to the Claude API. Now the developer is letting executed code call the wash count tool directly.

That sentence has to go from one specific message. The feature is programmatic tool calling: the tool sets `AllowedCallers: []string{"code_execution_20260120"}` and is declared beside `CodeExecutionTool20260120Param`. A pending call returns as a `ToolUseBlock`, and the user message answering it must contain only `tool_result` blocks. A text block beside them breaks the rule, and so does any other block type.

In the Go SDK, the developer therefore builds that message from the results alone. The same request also has to carry the container id as `anthropic.MessageCreateParamsContainerUnion{OfString: anthropic.String(id)}`, since the API rejects it otherwise.